**`client.skills.delete(skill_id)`**

`client.skills.delete` removes a custom skill (one you uploaded for Claude to use), identified by its skill ID, in the Anthropic Python SDK. Deleting the skill also deletes all of its versions. The Claude Cookbook custom Skills tutorial, published October 15, 2025, wraps the call in a `delete_skill` helper that returns `True` on success and `False` when an exception is raised.

```python
def delete_skill(client: Anthropic, skill_id: str) -> bool:
    try:
        # Deleting a skill also deletes all of its versions
        client.skills.delete(skill_id)
        return True
    except Exception as e:
        print(f"Error deleting skill: {e}")
        return False
```